**I run a production service that calls the Claude API with a legacy workspace key. Our environment already has an identity provider. Do I just mint a service account key and swap it in?**

Since an identity provider is available, the recommended replacement is Workload Identity Federation. With it, the workload needs no long-lived key at all.

The choice of replacement for a workspace key (the legacy Developer API key that acts as no one and works only in the workspace where it was created) depends on where the code runs. Personal and service account keys are the answer for code that has no identity provider and doesn't run on your own computer. Your service has one, so migrate it to Workload Identity Federation instead of issuing another key.